`build-report-lite.mjs` is the eval report builder that is always extracted with the claude-api skill. It writes one static `report.html` for a Claude app eval. The page holds the per-variant summary, a sortable per-case table showing the primary metric per variant, split, tags and prompt, and a link to each trace file, which is the stored transcript of a case. Transcripts are not inlined, and the page has no charts.